**How to start a load with `/apollo:sequence-load`**

The `sequence-load` skill belongs to the partner-built Apollo plugin for Claude Code and Cowork. It is user-invocable, and its argument is targeting criteria plus the name of an Apollo outreach sequence.

1. **See what sequences exist.** If you are unsure of the name, run the command below. It skips input parsing and shows all available sequences.

```
/apollo:sequence-load list sequences
```

2. **Write the request.** Describe the people you want, then put the sequence name after "to", "into" or "→", since the skill reads the name from the text that follows one of those markers. Two sample commands:

```
/apollo:sequence-load add 20 VP Sales at SaaS companies to my "Q1 Outbound" sequence
/apollo:sequence-load SDR managers at fintech startups → Cold Outreach v2
```

3. **State a number if you want one.** The first command asks for 20 contacts. The second gives no volume, so the default of 10 applies.

4. **Pick the sequence if asked.** The skill looks it up with the Apollo MCP Server tool `mcp__claude_ai_Apollo_MCP__apollo_emailer_campaigns_search`, with `q_name` set to the name you typed. When nothing matches, or more than one sequence does, Claude is told to show every available sequence in a table of Name, ID and Status and ask you to choose.

5. **Choose a sending account if asked.** Your linked email accounts are listed through `mcp__claude_ai_Apollo_MCP__apollo_email_accounts_index`. With only one account linked, it is used automatically. With several, the skill has Claude display them and ask which one to send from.